**Claude Academy's five-step method for picking a model**

The Claude Academy method for deciding which Claude model should run a prompt consists of five steps:

1. Decide how accurate a model must be.
2. Score each model on the same cases.
3. Work out what one call costs.
4. Compare models by what each completed task costs.
5. Pick the model with the accuracy you need at the lowest cost.

A case here is one input with its expected answer. You can follow the steps with your own prompt.